**Q: Did anyone on the Slack side comment when the Claude integration came out?**

A: Rob Seaman, Chief Product Officer of Slack at Salesforce, was quoted in Anthropic's October 1, 2025 announcement of the Claude and Slack integration. He said, "Every company is on its way to becoming an agentic enterprise, where AI agents work hand-in-hand with humans." In his view, partnering with Anthropic to integrate Claude into Slack and Slack context into Claude accelerates that journey, "bringing best-in-class AI directly into the flow of work." Seaman also described the partnership as bridging the gap between Claude and Slack users to create a seamless AI experience.